**Some response blocks have no `citations` field**

*My renderer assumes every text block in a Claude Messages API response has citations once I enable them on my `search_result` blocks. It breaks on some blocks. Are citations getting dropped?*

The assumption is the problem. A cited answer arrives as several `text` blocks. Those that draw on a search result carry a `citations` array of `search_result_location` objects, each repeating the result's `source` and `title`. Connecting text between them can lack the field entirely:

```json
[
  { "type": "text", "text": "\n\n**Available plans:** " },
  {
    "type": "text",
    "text": "Acme Dashboard is available on the Starter plan at $10 per user per month and the Enterprise plan with custom pricing.",
    "citations": [
      {
        "type": "search_result_location",
        "cited_text": "Acme Dashboard is available on the Starter plan at $10 per user per month and the Enterprise plan with custom pricing.",
        "source": "https://docs.company.com/pricing",
        "title": "Pricing Plans",
        "search_result_index": 1,
        "start_block_index": 0,
        "end_block_index": 1
      }
    ]
  }
]
```

Treat `citations` as optional, and render blocks without it as ordinary text.